The Access Transparency transparency log (beta) is written before the Compliance API Activity Feed serves an event, so the log can hold an entry for a brief time while the feed has not yet shown it. Verifiers should not count that gap as a discrepancy. The ordering also reveals nothing early, because an event is only added to the log after it becomes eligible to be served. On the feed itself, Access Transparency events show up within 2 business days of the access.